# Troubleshooting: `error_max_structured_output_retries` in the Claude Agent SDK

**Symptom.** You call `query()` with a JSON Schema (`outputFormat` in TypeScript, `output_format` in Python), and the result message arrives with the subtype `error_max_structured_output_retries` instead of validated data in `structured_output`.

**Check first.** Read the `errors` list on the error result message before you touch the schema. Two different causes end in this one subtype, and the list lets you tell them apart.

**Cause A: a model-fallback retraction.** The run can fail even though nothing failed validation. A model fallback is able to withdraw an output that had already been completed, in the middle of the stream. If no retry supplies a replacement, you get this error. When the `errors` list points to a retraction, the failure did not come from schema validation.

**Cause B: validation failures.** Here the agent could not produce valid JSON that matches your schema. The usual reasons are a schema that is more complex than the task supports, a task that is ambiguous, or an agent that ran out of retries while fixing validation errors.

**Fixes for cause B.**

- *Simplify the schema.* Deep nesting combined with many required fields makes a schema harder to satisfy. Cut it back to a small, focused shape, and add complexity again as you need it.
- *Clarify the prompt.* When a prompt is ambiguous, the agent has a harder time knowing which output to produce. A request such as "look at the code" leaves the target open, whereas "Find all TODO comments in this codebase and identify who added them" names both the items to collect and the detail wanted for each one.